**What is kept out of a launch ticket comment**

Five kinds of content are barred from the comment posted to a launch ticket: a work-product or privilege header, risk rationale, internal legal discussion, regulatory citations and escalation notes. What remains is a green, yellow or red status plus bulleted conditions phrased as instructions to the PM or engineering, such as "add PIA link to ticket before ship", each with its own owner and deadline. These limits define the redacted ticket-comment block that the launch-review skill requires in the product-legal plugin of Anthropic's claude-for-legal GitHub repository.